To keep a LinkedIn outreach message from overrunning the platform's character limit, the maximum is set well below it, at 300 characters. The platform limit itself is given as 400 characters, which leaves a margin of 100. Both the 300 target and the 400 figure are stated in the outreach formats guide of the compose-outreach skill, which belongs to the partner-built Common Room plugin in Anthropic's knowledge-work-plugins repository.